**Porting effort changes from the Claude API to Google Cloud**

A team that alters effort mid-conversation on Claude Opus 5 through the Claude API does not need a different header name when moving to Google Cloud. The value `mid-conversation-output-config-2026-07-01` applies on both. Google Cloud support arrived in beta on September 3, 2026, and also included Claude Fable 5.1 and Claude Mythos 5.1. The feature in question is per-message effort.